Vets at a chain of animal clinics draft care sheets with Cowork on their phones and ask Claude questions in Slack. The chain's developer wants to gather that work into a shared knowledge base and needs to know where the Compliance API keeps it.

The API calls these remote sessions: conversations that run in the cloud rather than on a user's machine. Cowork sessions started on claude.ai web or mobile carry the `product_surface` value `cowork_remote`, and Claude Tag sessions started in Slack carry `claude_tag`. They run in Anthropic-managed environments. A Claude Tag session can also run on a self-hosted runner pool, and the remote endpoints still return it.

She lists both kinds with `GET /v1/compliance/apps/sessions/remote`, using a Compliance Access Key with `read:compliance_user_data`. The endpoints are for Claude Enterprise organizations only, and coverage of some products is in beta.